**I put our LLM gateway token in the repo's `.claude/settings.json` under `env`, and a curl request to the gateway works. Yet `claude` still opens a login screen. What am I missing?**

It's a matter of timing. In an interactive Claude Code session, the `env` block of a project's `.claude/settings.json` or `.claude/settings.local.json` takes effect only once the first-run wizard and the trust prompt are behind you. Before that point, the CLI holds no credential of its own, so it asks you to log in even though your curl test succeeded.

Move `ANTHROPIC_AUTH_TOKEN` to a place read before first-run setup: a shell export, the `env` block in `~/.claude/settings.json`, or managed settings. For a gateway that reads the `x-api-key` header, use `apiKeyHelper` in `~/.claude/settings.json` or managed settings.